**"Adjust workflows" in knowledge-work plugins**

"Adjust workflows" is one of four customizations that Anthropic's README lists for plugins in the knowledge-work-plugins repository. It consists of modifying a plugin's skill instructions "to match how your team actually does things, not how a textbook says to." Skills are the part of a plugin, kept in its `skills/` folder, that carry domain expertise and step-by-step workflows for Claude. Because every plugin component is a markdown or JSON file, the change involves no code or build step.